An oral-history project wants one agent job to index 1,050 interview transcripts, consult ten separate collections of long-lived notes, and read both its website repository and its tooling repository. The developer is writing a check to run before submitting.

In Claude Managed Agents all of these are resources attached to a session, and the per-session rules differ by kind. File resources are capped at 999. Resources of `type: "memory_store"`, which hold memory that persists across sessions, are capped at 8. A session can attach more than one GitHub repository.

Measured against those rules, the two repositories are fine. The 1,050 transcripts exceed 999, so they need to be divided across at least two sessions. Ten note collections exceed 8, so each session has to attach a selection of them or the project has to merge some.